Variance commentary, the written explanation of how actual results differ from plan, can be produced line by line inside the workbook. A user with a Q3 actuals sheet and a Q3 plan in the same file asks Claude to compare the two and write the commentary in column F beside each line item. This is a standout use of Claude in Excel, part of the Claude add-in for Microsoft 365.